The clinical-note-extract skill, part of the healthcare plugin in Anthropic's GitHub repository anthropics/healthcare, includes a sample note among its assets. The file sits at `plugins/healthcare/skills/clinical-note-extract/assets/sample-note.md` and takes the form of a pulmonary consult note. Its heading reads "SYNTHETIC SAMPLE — NOT A REAL PATIENT", which means that the patient, the clinicians who appear in it and the measured values are all invented. The skill itself performs structured extraction from clinical notes, returning one record per note.